**Q: What's an agent supposed to do when the spot it's translating has no row in the inventory file? Stop and wait for a human? (Claude Code Migration Kit)**

No, it keeps going. The kit's `RULEBOOK.md` template treats a site missing from `migration/inventory.tsv`, the file where gap decisions such as ownership or nullability are looked up, as an inventory bug. The implementer is told to do three things: flag it, apply the UNKNOWN rule, and keep moving. The UNKNOWN rule means translating to the most conservative representation the target language offers and marking the spot with `TODO(port):` plus the open question. The template's wording on that rule is "UNKNOWN is an answer; a stalled batch is not."